**List cost inputs and their prices**

List cost for a Claude Managed Agents (beta) session, the total that a session budget is checked against, draws on three sources:

- Running time is priced at $0.08 USD per hour.
- Web searches are priced at $10 USD per 1,000 searches.
- Model tokens are priced at the list price of each model that served them.

All three are priced continuously at public list rates as the session works.